**Which tool handles each scheduling job in a Claude Code session**

Scheduling a prompt takes three inputs: a 5-field cron expression such as `0 9 * * *`, the prompt itself, and whether it recurs or fires once. Claude passes them to `CronCreate`. Reviewing each task's ID, schedule, next run time and prompt is the job of `CronList`, and showing next run times in its terminal rows needs Claude Code v2.1.299 or later. Cancelling a task by its ID goes through `CronDelete`.